Inheriting two old screen-clicking bots for a car rental company, a new hire finds different tool type strings and dated header values in each codebase and wants to know what they are.

Both bots use earlier versions of Claude Platform's computer use tool, which lets Claude take screenshots and control a desktop's mouse and keyboard. The earlier tool versions are `computer_20251124` and `computer_20250124`. The dated headers are the beta headers listed for computer use: `computer-use-2025-11-24` and `computer-use-2025-01-24`.

An integration on either earlier version can be migrated to the `computer_toolset_20260801` toolset, whose requests need no beta header. The model matters to that decision. Claude Opus 5.5 on the Claude API accepts only the toolset and answers earlier versions with a 400 error, while Claude Opus 4.7, Claude Opus 4.6, Claude Sonnet 4.6 and Claude Opus 4.5 support only `computer_20251124`.